**What's involved in getting Inference hooks running for our Claude Enterprise org? Do I just paste in a URL?**

There is more to it than the endpoint. Configuration covers these tasks:

- Allow Inference hooks for your organization.
- Set up and test your AI security server, the HTTPS service that returns allow or deny verdicts.
- Choose what to check, and how failures are handled.
- Enforce verdicts.

Among the check settings, **Check prompts and tool calls** is on by default. Tool call events also need **Validate tool calls**, and beta file checks need **Check files**. Whoever does the setup needs the `organization:manage` permission in claude.ai, which only the Owner and Primary owner roles hold. Nothing has to be installed on user devices.